Esan Durrani, CEO of the Claude-powered education company StudyFetch, argued in Anthropic's case study that AI is the next essential skill for students. "Today's students need to master AI just like previous generations learned word processing," he said. When StudyFetch demonstrates its platform to institutions, Durrani added, it reminds them how teaching students to use Microsoft Word or Google Docs became essential.